Tools meant to be executed during a streamed Claude exchange get an argument of their own in Go. The beta streaming tool runner in the Claude API Go SDK receives them first, separately from the request params, as a `[]anthropic.BetaTool` passed to `NewToolRunnerStreaming`. One case adds a second entry: setting `EagerInputStreaming` on a tool also requires a `BetaToolParam` for it in `params.Tools`, and the tool's handler must then check the input because the runner doesn't validate it against the schema.

```go
runner := client.Beta.Messages.NewToolRunnerStreaming(tools, anthropic.BetaToolRunnerParams{BetaMessageNewParams: params, MaxIterations: 5})
```